**Answers about annual reports that readers can check**

An investment research tool extracts plain text from company reports before sending it to Claude. The charts vanish and the tables turn to jumbled numbers. Analysts also want to know which passage backs each statement, and currently they search the report by hand.

Two Claude Platform features fit. PDF support lets you send the PDF itself, and Claude reads the text, pictures, charts and tables in it. That removes the need for the lossy extraction step.

Citations addresses the checking problem. With this feature, Claude's answers about your documents cite the exact passages that support each claim. The tool can show those passages next to the answer, so an analyst who reads a claim about revenue can see the supporting text in the report.